**What a user can see, and what is kept, when Claude shows colleague insights**

No conversation content is stored, and a user's existing Cloverleaf permissions determine which people and which insights Claude shows. Anyone or anything the user is not allowed to view in Cloverleaf is not surfaced in Claude. Both statements come from the Claude marketplace listing for Cloverleaf, which describes its personality insights integration with the words "Everything is permission-scoped."